An IT administrator named Farah has chosen the package mirrors that builds should download from. Two gaps remain: when a command reaches for another host, Claude Code asks the developer, who tends to click yes, and developers can extend the list of approved hosts themselves.

Claude Code's sandbox, which isolates Bash commands on macOS, Linux and WSL2, keeps a network allowlist, and two keys tighten it. `sandbox.network.strictAllowlist` denies hosts outside the allowlist instead of prompting, which closes the first gap. It is allowed in user settings (`~/.claude/settings.json`) or managed settings, and not in project or local files.

For the second gap, `sandbox.network.allowManagedDomainsOnly` locks the network allowlist to managed settings. It can go only in managed settings, meaning the settings an organization deploys. Since managed settings accept both keys, Farah can deploy them together there.